The sandboxed Bash tool is built into Claude Code and isolates Bash, PowerShell, and Monitor tool commands along with their child processes. Docker is not required. Setup effort is minimal on macOS and low on Linux and WSL2, and native Windows is not supported. Its coverage has a limit: Claude Code's built-in file tools, MCP servers, and hooks fall outside the sandbox and still run directly on the host.